**Commonly confused: Claude in a Microsoft-based company**

An administrator whose company runs on Microsoft products will meet several Claude offerings that sound related and serve different needs.

**The Microsoft 365 connector and Claude in Microsoft Foundry.** The connector links Claude to Outlook, OneDrive, Teams and other M365 services. It is one of Claude's pre-built connectors, which are ready-to-use integrations with popular enterprise tools. Others in that family include Google Drive, for accessing, searching and referencing files in conversations, and GitHub, for repos, PRs, code search and issues. Claude in Microsoft Foundry is a developer tool with another purpose: it gives access to Claude models through Microsoft Foundry. An employee who wants Claude connected to OneDrive needs the connector, and a developer who wants Claude models by way of Foundry needs Claude in Microsoft Foundry.

**Web connectors and desktop connectors.** These are the two connector architectures that Claude supports. Web-based connectors use Remote MCP, and the pre-built web connectors belong to that group. Desktop connectors form the other architecture.

**Claude Desktop on Windows.** Claude Desktop is the app installed on a computer. IT can deploy it across the enterprise via MDM (mobile device management), apply managed configuration, and maintain extension allowlists that name the permitted extensions. This deployment path isn't limited to Windows. It also supports macOS, so a company with some Macs can include them in the plan.